An `errored` result carrying an `invalid_request_error` is what a request in a Claude API Message Batch receives when it asks to bill the customer behind a user profile, which Message Batches does not currently support. The failure is limited to that request: no one is charged for it, and the rest of the batch proceeds normally. The cause is `"bill_to": "user_profile"` in the request's `billing_policy`, and the fix is to drop that parameter or use `"bill_to": "self"`.